**`system=[{...}]` for manual prompt caching in Python**

`system=[{...}]` is the list form of the system prompt in the Claude API Python SDK, and it is the form used to cache a system prompt manually. Each entry is a text block with `type` and `text`. Adding `"cache_control": {"type": "ephemeral"}` to the block marks it for prompt caching, with a default time-to-live of 5 minutes. The list replaces the plain string that `system` otherwise holds.

```python
response = client.messages.create(
    model="claude-opus-5-6",
    max_tokens=16000,
    system=[{
        "type": "text",
        "text": "You are an expert on this large document...",
        "cache_control": {"type": "ephemeral"}
    }],
    messages=[{"role": "user", "content": "Summarize the key points"}]
)
```